**Worked example: taking inventory of Compliance Access Keys**

An administrator wants to know which keys can reach the Claude Compliance API for a parent organization. The effective organization settings endpoint supplies this in its `api_keys` array, alongside the settings themselves:

```bash
curl --fail-with-body -sS \
  "https://api.anthropic.com/v1/compliance/organizations/91012d09-e48b-438e-a489-1bebfd8fa6f9/settings" \
  -H "x-api-key: $ANTHROPIC_COMPLIANCE_ACCESS_KEY" \
  -H "anthropic-version: 2026-10-21"
```

The reply has `type` set to `effective_organization_settings`, followed by `organization_id`, `settings` and `api_keys`. One key entry reads:

```json
{
  "type": "compliance_api_key",
  "id": "apikey_01Hx7k2mP9nQ4rS6tU8vW0xY",
  "name": "Compliance Export Key",
  "scopes": ["read:compliance_activities", "read:compliance_org_data"],
  "is_active": true,
  "created_at": "2026-03-14T09:30:00Z",
  "created_by_id": "user_01Jz3a4bC5dE6fG7hI8jK9lM",
  "expires_at": null
}
```

These eight fields describe each key. The `created_by_id` value identifies the user who made the key and may be `null`. No secret value ever appears.

A single request is enough when the calling key covers the parent, because the array holds every Compliance Access Key configured for the parent organization and is the same for any linked organization queried. A key for one organization is the exception: it sees only that organization's keys.

The administrator then sorts the entries. Those with `is_active: false` are deactivated and are listed so that earlier access can be reviewed. Entries whose `scopes` contain only `read:compliance_org_settings` are cleanup candidates. That scope was what the settings endpoint required before June 30, 2026; it is now retired, grants no access, and cannot be given to new keys. Such a key gets 403 Forbidden, so any job still using it needs a new key with `read:compliance_org_data`.